An escape room hint bot rewrites its standing instructions each time players enter a new room. Its developer saw that Anthropic priced exactly this kind of edit in October 2026 and concluded that the only penalty is money.

That conclusion skips a condition. Every request in those prompt caching tests sent an earlier thinking block back and left `prefix_mismatch_behavior` unset. The API let the failing thinking blocks through, which is why the system prompt edits were accepted. On the Claude API, the same edit can get a 400 error on Claude Fable 5.1, Claude Opus 5.5, Claude Sonnet 5.5, and Claude Haiku 5.5.

The bot can leave its system prompt fixed and send the room details as a mid-conversation system message or at the end of the newest user turn. In the October 20 test, both placements read the whole cached conversation and wrote only the new text.